Rejected-retry recovery for fallback credit (a Claude Platform beta, header `fallback-credit-2026-07-01`) tries these requests on another model, moving down the list after each 400 error:

1. The original messages plus a continuation of the refused partial response, sent with the refusal's credit token.
2. The original messages unchanged, again with the token.
3. The original messages with no token, billed at the normal price.

The third request is left off the list when server tools ran during the refused request, since sending it would run them again.